Fifteen headlines and 4 descriptions for each ad, together with the relevant campaign and ad group columns, are exported into a CSV file that can go straight into Google Ads once a person has manually reviewed it. This export is the final step of the responsive search ads workflow that Austin Lau, a growth marketer at Anthropic, starts in Claude Code with his custom `/rsa` slash command.